If two clinical notes give different values for the same thing, resolving the disagreement falls to the caller. Questions of causality, of temporality across notes and of eligibility logic belong to a downstream skill. Both cross-note reconciliation and reasoning over extracted values are listed in `failure-modes.md` among the things that Anthropic's clinical-note-extract skill, part of the healthcare plugin in anthropics/healthcare, does not solve.